**Which error follows which mistake in a refresh**

Adding a `scope` parameter to a Linked billing refresh request (Claude Platform OAuth, beta), or removing `billing:attribution` from the app, yields `invalid_scope`. A failed client assertion, the JWT from your identity provider, yields `invalid_client`. A missing default workspace or a removed `offline_access` scope yields `unauthorized_client`, and `error_description` usually names the cause. Other request faults appear as errors such as `invalid_request`. None of these `4xx` responses revokes tokens, so repair the problem and send the refresh again, unless the operator service account was changed or archived. `429` and `invalid_grant` follow separate rules.